**Experienced with the Plugins API but new to `components`: what does `name` mean for a hook or CLI, and is the array order stable enough to diff?**

The order is defined. The Claude Enterprise Plugins API lists the served version's components by type, in the order `skill`, `mcp_server`, `command`, `agent`, `hook`, `cli`, and then by name. Each entry has `type`, `name`, and `description`.

Three types give `name` a particular meaning:

- **`mcp_server`:** the server's key in the manifest.
- **`hook`:** the event the hook runs on.
- **`cli`:** the executable's name.

For those same three types, `description` is always `null`. Your diff also needs to handle `components` itself being `null`, which means the components were not recorded.